**A Claude Code session that starts without ultracode despite the flag**

A session can open with ultracode (dynamic workflow orchestration) switched off even though you asked for it at launch. The cause is either that workflows are off or that the model lacks `xhigh` effort. Claude Code still starts, using the top level permitted by the model and any cap, never above `xhigh`. Opus 4.6, which has no `xhigh`, would start at `high` if no cap lowers it. This is how `--effort ultracode` behaves when ultracode is unavailable.